**Starting browser or computer calls before the response finishes**

Out of the box, the tool runner in the Anthropic Python and TypeScript SDKs holds a turn's calls until Claude has finished responding. The beta browser and computer toolsets allow a call to begin mid-stream instead, which is known as early start. It takes two runner options, and one of them changes your loop: with streaming on, each iteration hands you a stream in place of a message. In TypeScript, pass:

```typescript
stream: true, runToolsEagerly: true
```

The Python options are `stream=True` and `run_tools_eagerly=True`.